**Q: Can I give Claude an instruction partway through a conversation that expires on its own? I don't want it steering every later turn.**

Yes. The Claude API offers turn-scoped system messages for this. Such a message is an entry in `messages` with the `system` role and a `clear_at` field, and its instruction holds only until the next user message. In the Python SDK, a progress reminder for an agent looks like this:

```python
messages.append(
    {
        "role": "system",
        "content": "The user hasn't heard from you in a while: "
                   "say in a few words what you're doing, then continue.",
        "clear_at": "next_user_message",
    }
)
```

Anthropic's Python example for reminding a quiet agent sends these messages through `client.beta.messages.create`, with `mid-conversation-system-clear-at-2026-08-21` among its `betas`.